**nvflare-autofl**

`nvflare-autofl` is a skill in the NVIDIA FLARE plugin in the Claude marketplace. It is meant for agent-assisted Auto-FL optimization of an NVFLARE (NVIDIA FLARE) job that already exists, in simulation, POC, or production. Its description also sets a limit: "Do not use for code conversion, diagnosis-only work, or deployment setup."